# How to roll out edited values to a Claude Enterprise MCP tunnel with Helm

These steps apply to an MCP tunnel in Claude Enterprise that was installed on Kubernetes with Helm. They use the default file `values.yaml` and the default name `mcp-tunnel`. If your install has another install name, put it in place of `mcp-tunnel` in every step and command.

1. Edit `values.yaml`.
2. Find the chart version and the chart digest that you recorded.
3. Upgrade, and chain the two rollout checks behind the upgrade:

```bash
helm upgrade mcp-tunnel \
  oci://us-docker.pkg.dev/anthropic-public-registry/charts/tunnel:<chart-version>@<chart-digest> \
  -n mcp-tunnel \
  -f values.yaml &&
  kubectl -n mcp-tunnel rollout status deployment/mcp-tunnel &&
  kubectl -n mcp-tunnel get pods -l app.kubernetes.io/component=gateway
```

The `-f values.yaml` argument should point at your complete file. Avoid `--reuse-values`: with that flag, a route that you deleted can be kept by Helm.

The first `kubectl` command follows the rollout of the deployment. The second lists the pods labeled `app.kubernetes.io/component=gateway`, which is where you judge the result. Two conditions together mark the change as complete: no old pod remains in the list, and each new pod is Ready. For these pods, Ready means connected to Anthropic.

New pods that don't become Ready call for action right away. The old pods that are left still serve, but only until they restart, so correct whatever stalled the rollout immediately.